**Q: Am I right that the Brightcove plugin for Claude handles live streaming too, and not just the video library?**

A: Yes. The Brightcove MCP server, which connects Claude to your Brightcove account, lets you create and manage live jobs and their schedules from Claude. It reaches beyond library management in two other ways as well. You can create and configure players and embeds, and you can query analytics at both the video level and the account level. All of this is requested in plain language, and each action runs under the permissions of your Brightcove account. The plugin's marketplace summary names videos, players, live streams and analytics among the things it manages.